`read_url` and `read_urls` are the two reading tools in Lyrenth, a Claude marketplace plugin that turns public URLs into clean Markdown. `read_url` reads one page. `read_urls` batches up to 20 URLs in a single call and applies per-URL error isolation, meaning that a failure on one URL does not block the rest of the batch.